Felipe runs change management for an engineering group and prefers that a network hiccup never cause Claude Code to load different identity files partway through a session. He wants new files adopted only at more predictable moments.

Since v2.1.232, Claude Code re-reads its mutual TLS (mTLS) client certificate and key when an API request fails with a connection-level error, such as a connection reset or TLS handshake error. One environment variable switches that re-read off:

```bash
export CLAUDE_CODE_DISABLE_MTLS_RELOAD_ON_STALE_CONNECTION=1
```

With it set, rotated files are picked up on just two occasions: when Claude Code next applies settings, for instance after the organization changes the `env` block in managed settings, or at the next startup. Felipe exports it before launch, because shell variables are read once when Claude Code starts.